Environments in Claude Managed Agents are reusable configuration templates for spinning up containers in Anthropic's infrastructure. A developer might define several of them, one per use case: for example, one for data visualization and another for web development, each with a different set of packages. The developer describes the configuration, and Anthropic handles scaling, container lifecycle, and work orchestration.